**Q: I've used Claude for a while, and I don't want another overview that leaves me with nothing but notes. Do I come out of AI Fluency for Scientists with anything usable?**

Yes. In the Claude Academy course AI Fluency for Scientists (beta), you build three things. The first is a workspace where Claude already knows your research, so you stop explaining it. The second is an agent that finds the new papers in your field and reports to you every week. The third is a five-task benchmark, meaning your own test of AI performance, which shows whether a new model is better at your work. Most of the course's lessons are hands-on exercises in Claude.